To report only the limits a Claude workspace takes from its organization, a Python script can read all applicable limits and filter on `limit.source.type`, printing `limit.type` and `limit.value` for each match. No paging code is needed, since iteration requests more pages as required. The Python SDK call behind this is `client.organization.workspaces.rate_limits.list` with `include_inherited=True`, which reaches the Rate Limits API and requires Admin API credentials.

```python
client = anthropic.Anthropic()

for entry in client.organization.workspaces.rate_limits.list(
    "wrkspc_01JwQvzr7rXLA5AGx3HKfFUJ",
    include_inherited=True,
):
    for limit in entry.limits:
        if limit.source.type == "organization":
            print(entry.group.type, limit.type, limit.value)
```